**We reconnected a GitHub org and old entries reappeared in our Bundle**

*I cleared both repository lists through the Claude Tag API while the org was disconnected. Where did they come from?*

They never left. In the Claude Tag API (beta, Claude Enterprise organizations only), a Bundle keeps access to a disconnected GitHub organization without listing it, even after both lists are cleared. That access can work and be listed again if the connection comes back. The same applies to a repository that the GitHub App stopped reaching, if the repository comes back. Change this unlisted access in claude.ai. There is one exception: adding an `owner/*` entry drops access to the repositories that the GitHub App stopped reaching in that GitHub organization.